Claude Sonnet 5.6 and Claude Haiku 5.5 cover different needs on Claude Platform. Claude Sonnet 5.6, with the ID `claude-sonnet-5-6`, is meant for everyday tasks and offers the best combination of speed and intelligence. Claude Haiku 5.5, with the ID `claude-haiku-5-5`, is the fastest of the current models and is meant for high-volume, latency-sensitive tasks.